A self-hosted sandbox worker in Claude Managed Agents (beta) can act as the code behind custom tools, meaning tools that your code executes when the agent calls them. The worker runs inside your sandbox, so a tool it serves can use the internal services, the credentials and the network egress configured for that sandbox. The tool's reach ends there, with no access beyond that configuration.